**How can I demonstrate to Claude that a tool parameter may be skipped?**

Leave it out of one entry in `input_examples`. That optional field is an array of example input objects, and it lives inside the tool definition you pass in the Messages API `tools` parameter. In this Python definition, only `location` is required:

```python
{
    "name": "get_weather",
    "description": "Get the current weather in a given location",
    "input_schema": {
        "type": "object",
        "properties": {
            "location": {"type": "string"},
            "unit": {"type": "string", "enum": ["celsius", "fahrenheit"]},
        },
        "required": ["location"],
    },
    "input_examples": [
        {"location": "San Francisco, CA", "unit": "fahrenheit"},
        {"location": "Tokyo, Japan", "unit": "celsius"},
        {"location": "New York, NY"},
    ],
}
```

Two entries cover the two `unit` values, and the New York entry omits `unit` to show that it's optional. All three are valid against the `input_schema`, as every example must be.